**A Terraform provider block unexpectedly uses the Enterprise Admin API key**

An Anthropic provider block with no credential argument can take whatever `ANTHROPIC_API_KEY` holds, including an Enterprise Admin API key meant for Claude Tag in Slack. Setting `profile` in each of the other blocks prevents it:

```hcl
provider "anthropic" {
  organization_id = "00000000-0000-0000-0000-000000000000"
  profile         = "team"
}
```

That Enterprise key is the credential for the beta `anthropic_beta_claude_tag_*` resources, which don't take the provider's usual credentials. They belong in a separate configuration or a dedicated provider block pinned to the Claude Enterprise organization.